An instructor teaching an evening course on front-end development wants her students' AI assistants to look up Vuetify documentation. Most students have never signed up for anything on the Vuetify side, and she asks whether each of them must register first. She also plans to publish demos herself and expects to paste a secret key somewhere.

With Vuetify MCP, the official hosted Model Context Protocol server for Vuetify, access depends on the kind of tool. The public documentation tools work with no account, so her students can start looking things up right away. Creating or updating Vuetify Bins, Playground demos and vtfy.link short URLs is different: those actions use Vuetify One OAuth, not a pasted API key. To publish her demos she authorizes through Vuetify One OAuth, and there is no key to paste.